A stop set above what healthy tasks need is judged on the worst case of a Claude API workload. Stops are limits enforced outside the model: `max_tokens`, a cap on calls per task and a task timeout. Placed at that height, a stop rarely moves p50 or p90 latency (the median and 90th-percentile task times), so those two figures are the wrong place to look for its benefit.